**What latency can I promise for memories shared between running agents?**

*Designing a planner agent and an executor agent that pass notes through one memory store, both self-hosted. I need a number for the design doc.*

There is no fixed number to give. In self-hosted Claude Managed Agents sandboxes (beta), a change made in one running session appears in another only after both sessions have synced: the planner's worker must upload the note, and the executor's worker must then download it. Syncs happen after tool calls once the interval has elapsed, so the delay depends on when each agent calls tools.

Lowering `memory_sync_interval` on `EnvironmentWorker` (15 seconds by default, 5 at minimum) shrinks the window in which a session reads stale memories. The price is more requests to the memory store.